**`bill_to` is definitely `"user_profile"`, so I suspect the profile itself is behind my `linked_billing_required` errors. What would I fix?**

There are two possible profile problems when Anthropic has limited your organization to billing customers under linked billing (Claude Platform OAuth, beta).

The profile may be linked to the same organization that owns your app. That link works only while the app's status is **Testing**. In any other status, bill a customer's profile instead.

Otherwise, the profile's `access_type` may be something other than `passthrough`. Update the profile with this field:

```json
"access_type": "passthrough"
```

The update can take about 10 minutes to take effect, so a `403` right after the change doesn't show that it failed.